An agent built with the Claude Agent SDK can be set up so that a tool call which would otherwise raise a permission prompt gets denied instead, skipping the `canUseTool` callback that normally handles approvals. Most calls covered by an allow rule continue to run, and an installed mod is still able to approve some of the calls that would have prompted. The permission mode that produces this behavior is `dontAsk`.